**Okay, so say the lead-triage skill has ranked my leads. What happens next? I'm new to this and not sure what I'd even ask for.**

The happy-path example of the lead-triage skill in Anthropic's Small Business plugin closes its ranked list by offering two follow-on actions, each with a sample phrase to reply with:

```
Draft follow-ups for any of these? (e.g., "draft for 1 and 2")
Propose call slots? (e.g., "find times for Sarah and Marcus")
```

The first offer is to write follow-up emails for whichever leads the owner picks, here named by their rank numbers. The second is to suggest times for calls with chosen leads, here named by first name. Sarah and Marcus are the top two sample leads in that example.